An account director at an advertising agency refuses to let his team use an AI assistant on client reports. His worry is that one wrong figure reaches a client, who then moves real budget because of it. Anthropic's case study of Supermetrics, which offers a Claude connector for marketing data, says this same risk kept many agency teams from trusting AI with client-facing work. A mistaken number in such a report is expensive precisely because someone spends money on the strength of it. Supermetrics treated that cost as the deciding factor when evaluating models: in every round of model testing, it ranked accuracy and consistency first.